**What does "worktree kept because session `<id>` also uses it" mean in Claude Code? I deleted a background session and expected the folder to disappear.**

A second session shares the same worktree, the isolated git checkout where background sessions edit files. Your deletion did go through: the session you deleted has left the list. The worktree, however, stays on disk with its uncommitted changes. You can meet this case with either deletion route, `Ctrl+X` twice in agent view (the research-preview `claude agents` screen) or `claude rm`.

To remove the worktree:

1. Wait until the other session, the one whose ID the message names, finishes.
2. Commit and push whatever you want to keep.
3. Delete that session too.